**Q: I clicked "Publish to org" on my Claude skill and now it's waiting for review. Is it locked? How will I know what happened?**

Your copy isn't locked. On Claude Team and Enterprise plans, "Publish to org" submits a skill to the organization's library, and while a required review is underway you can keep using and editing your copy. You can also withdraw the submission.

To follow progress, look at the status shown on the skill. It reads pending, changes requested (accompanied by the reviewer's note), or published. When the skill is approved, you get an email.